# Archiving an agent in Claude Managed Agents on Amazon Bedrock

Claude Managed Agents on Amazon Bedrock has an operation named Archive Agent, which belongs to the beta part of the Claude API. Its purpose is to archive one agent, and it is reached with the method and path `POST /anthropic/v1/agents/{agent_id}/archive`.

The braces in the path mark a path parameter, a value that the caller writes directly into the URL. Archive Agent has exactly one: `agent_id`, a string holding the unique identifier of the agent to archive. For the example agent `agent_011CZkYpogX7uDKUyvBTophP`, the path becomes:

```
POST /anthropic/v1/agents/agent_011CZkYpogX7uDKUyvBTophP/archive
```

Two request headers are defined for the operation, and both are optional. The first, `anthropic-version`, is a string. The second, `anthropic-beta`, is an array of `AnthropicBeta` values.

A successful call answers with HTTP status 200 and a `BetaManagedAgentsBedrockAgent` object. That type represents a Managed Agents `agent` on Amazon Bedrock, so the caller receives the agent record itself. In Anthropic's example response the object carries `"type": "agent"`, and its remaining fields can be read in four groups:

- The naming fields are `id`, `name`, `description`, `resource_arn` and `version`.
- The history fields are `created_at`, `updated_at`, `archived_at` and `created_by`.
- The configuration fields are `model`, `system`, `tools`, `skills`, `mcp_servers` and `multiagent`.
- The other two fields are `metadata` and `execution_identity`.

Some of these values can be null. The example object shows `null` for `archived_at`, `multiagent` and `resource_arn`, and it shows `1` for `version`.